Tomás, a bootcamp graduate in his first job, has been asked to make a browser video room react when things happen during a call. He also needs a way to stop reacting once a panel of the page is closed.

In the Zoom Video SDK for Web, both jobs go through the `client` object. An app registers an event listener, a function that runs whenever a named event fires, with `client.on`. It removes a listener with `client.off`. The event-handling guide in the Zoom plugin for Claude shows the pattern:

```javascript
// Register event listener
client.on('event-name', (payload) => {
  // Handle event
});

// Remove event listener
client.off('event-name', handlerFunction);
```

Tomás replaces `'event-name'` with a real event such as `'user-added'`. The handler receives a `payload` that describes what happened. Removal takes two arguments, the event name and the handler function, so he keeps a reference to any handler he plans to remove.